Ivan runs operations for a small SaaS company. He pastes the same long instructions into Claude Code for recurring chores, and he spends much of each session approving actions one by one.

Two sets of Claude Code tools apply. For automation, the key pieces are the `.claude/skills/` directory, the `.claude/agents/` directory and the `--agent` flag. Ivan can turn a repeated chore into his own skill by adding a `SKILL.md` file under `.claude/skills/<name>/`. For permissions, the key tools are `/permissions`, auto mode and `/sandbox`, in an area that covers pre-approvals, sandboxing and long-running tasks. Sandboxing carries a condition: it is off by default and may be disabled by an organization's policy. If a command returns "not available," the administrator has likely not enabled it for the workspace, and `/help` shows what the session offers.